`models[]` is one example of the list filters in Claude's Usage and Cost Analytics API, currently in beta. Most dimensions available for grouping have a filter of this kind, and a filter can be used whether or not the request includes `group_by[]`. Sending `models[]=claude-sonnet-5` with no grouping, for instance, restricts the totals to that model. Spelling needs care: the API doesn't reject a mistyped model name. The value matches nothing, and no error comes back.